# Questions administrators ask about delegating smart reports in Claude Enterprise

Smart reports show how a Claude Enterprise organization uses Claude. A delegate is a member, such as a team lead or department head, who has been allowed to run them without being made an admin.

**Can a delegate look at the entire company?**
No. Delegates report only on the groups, departments or cost centers assigned to them, and a whole-organization choice never appears. They see the reports they ran and any that others share with them.

**Are privacy rules looser when a delegate runs the report?**
They are not. The same privacy guardrails apply to reports that delegates run.

**Will delegates see individual email addresses?**
That depends on one organization setting. The attributed view shows user emails and session IDs, and it appears only while **Allow attribution to individual users** is on. With the setting off, delegates don't get that view.

**Can a manager use these reports in performance reviews?**
Smart reports should not be used to evaluate individual performance or to make employment decisions. Their purpose is understanding adoption and planning the organization's investment in Claude.

**Do delegates have their own monthly allowance?**
No. Each report a delegate runs counts toward the organization's monthly smart reports limit.

**What about reports running simultaneously?**
The organization has a limit on how many reports run at once, and delegates share it. A report started by a department head draws on the same limit as one started by an admin.